A research software engineer leaves a proof search running unattended and asks how the planning agent, which starts fresh at every step, learns that time is nearly up. The siege skill of the math-proof plugin (`/math-proof:siege`) puts a `{HORIZON}` placeholder in the judge's plan brief, its per-round instructions. The placeholder is empty while the round number r ≤ MAX_ROUNDS−2, where MAX_ROUNDS is the limit on rounds. At r = MAX_ROUNDS−1 it tells the judge: "So at most one further round can run after this one." At r = MAX_ROUNDS it reads: "So this is the final round: whatever its queries return goes straight to the proof-writing steps, with no further round to act on it." Both texts are inserted with a leading space.